**Workspace lifecycle through the API**

*We spin up an Anthropic workspace per project and tear it down afterward. I assumed there would be a `workspaces.delete()` like invites have. What operations do I actually get?*

The teardown operation for workspaces is `archive`. Claude's Admin API (organization management) serves workspaces at `/v1/organizations/workspaces`, and the Python SDK accessor `client.beta.organization.workspaces` has `create`, `retrieve`, `list`, `update` and `archive`. So your lifecycle is `create` when a project starts, `update` as it changes, and `archive` when it ends.

```python
for ws in client.beta.organization.workspaces.list():
    print(ws)
```

On the command line, the `ant` CLI covers four of those verbs: `ant beta:organization:workspaces create`, `list`, `update` and `archive`. To fetch a single workspace, use the SDK's `retrieve` method.